The brand-review skill in Anthropic's Marketing plugin lists nine grammar and mechanics choices to document and enforce consistently. They are the Oxford comma (yes or no), sentence case or title case in headings, contractions (use or avoid), em dash spacing (spaces or none), numbers (spell out 1-9 with numerals for 10+, or always numerals), "%" or "percent", the date format, 12-hour or 24-hour time, and periods or no periods on list fragments.